**Allow the request** is the only Inference hooks **Mode** in which a request that proceeded without a verdict gets its own Activity Feed record, and **Enforce verdicts** must be on too. The record gives one of three reasons: `endpoint_timeout`, `endpoint_error` for any other problem calling your AI security server, or `internal_error` for a failure on Anthropic's side. With **Block the request** or **Shadow mode** selected, a Claude Enterprise organization's feed has no individual entries for failed requests.